A staff engineer has one automated reviewer that comments on every change in the same way, whether it fixes a typo or rewrites a core module. He wants a way to tell which changes deserve a closer look.

Doctolib was working on that problem at the time of Anthropic's Claude Code case study. Instead of one review agent, the healthcare company was building a multi-agent risk assessment framework. In it, agents cover privacy, security and other critical dimensions, and the purpose is to decide how much attention each code change needs. The framework was described as under construction, not finished. Doctolib Staff Engineer Nicolas Klarman explained the reasoning: "This approach allows us to collect concrete evidence of what works in practice, while progressively strengthening the security and reliability of our entire system."